On Tuesday the owner of a concert venue's Claude Enterprise organization said yes to a connector the box office had requested, yet the "new tool available" announcement never went out. The developer's listener on the Compliance API's Activity Feed waits for `admin_connector_request_resolved` with a `decision` of `approved`.

An owner approves a request by adding the connector in claude.ai, and that normally records only `mcp_server_created`. The same activity is recorded when an approval made with a key adds the connector. That key is an Enterprise Admin API key with the write scope for connector requests, calling the Connectors API, which is in beta for Claude Enterprise and unavailable with HIPAA readiness enabled. Listening for `mcp_server_created` catches both routes, which suits an announcement that a connector was added. The listener's key needs `read:compliance_activities` or `read:org_audit` to read the feed.